A Claude Enterprise integration can change a Plugin's served version without sending any beta header, provided that the request includes `anthropic-version`, for example `anthropic-version: 2026-10-21`. That version header becomes mandatory whenever the beta header is absent. The optional beta header in question is `anthropic-beta: ce-plugins-2026-09-01`, which the Plugins API's Update Plugin endpoint, `POST /v1/organizations/plugins/{plugin_id}`, accepts when it is sent.